Lena is drawing an architecture diagram for a Claude-powered project tracker, and a reviewer has circled one arrow. She drew the GitHub tool program talking straight to Claude, and she placed the connector piece in its own box outside her backend.

Both details need correcting for an application that uses an MCP client with Claude. The MCP client, the bridge to tool-providing MCP servers, lives inside Lena's own server. Her server, and neither the MCP client nor the MCP server, sends the requests to Claude. It makes the initial request carrying the user's question and the available tools, receives Claude's tool use request, and makes the follow-up request carrying the tool results. The MCP client exchanges messages with the MCP server, and the MCP server makes the API call to GitHub.